**Linked billing model list, by family**

Linked billing (beta, Claude API) bills requests to a customer's Claude organization and supports 20 models:

- Fable: `claude-fable-5-2`, `claude-fable-5-1`, `claude-fable-5`
- Mythos: `claude-mythos-5-2`, `claude-mythos-5-1`, `claude-mythos-5`, `claude-mythos-preview`
- Opus: `claude-opus-5-6`, `claude-opus-5-5`, `claude-opus-5`, `claude-opus-4-8`, `claude-opus-4-7`, `claude-opus-4-6`, `claude-opus-4-5-20251101`
- Sonnet: `claude-sonnet-5-6`, `claude-sonnet-5-5`, `claude-sonnet-5`, `claude-sonnet-4-6`
- Haiku: `claude-haiku-5-5`, `claude-haiku-4-5-20251001`

Two of the IDs end in a date: `claude-opus-4-5-20251101` and `claude-haiku-4-5-20251001`.